**Minimum logging for AI agents: what goes in, and how long do we keep it?**

At the Foundation tier of Anthropic's guide "Zero Trust for AI agents," the minimum viable level, action logging means comprehensive logs of agent actions with timestamps and context. Three kinds of activity are logged in full: tool invocations, data access and external communications. The records include the agent's identity, the details of the action and the context of the request. For retention, the guide says to keep logs according to regulatory requirements. These logs are the basis for incident investigation, compliance demonstration and behavioral analysis.